**How to Query an Investigation Log with the employment-legal Plugin**

These steps are for an attorney using the Employment Counsel Plugin (employment-legal) from Anthropic's claude-for-legal repository. They apply when an investigation is open and the attorney needs something from the record without re-reading every entry in the log.

**Step 1: Type the command and name the matter.** The skill is invoked as `/employment-legal:investigation-query`. Its argument hint is "[matter name] [question]", which means the matter name comes first and the question follows it.

**Step 2: Write the question.** The skill's own examples place the question on the line after the command. To find out what a respondent said about one event:

```
/employment-legal:investigation-query [matter name]
What did the respondent say about the December team dinner?
```

To locate disagreements between the two sides:

```
/employment-legal:investigation-query [matter name]
Where do the complainant's and respondent's accounts conflict?
```

To see what is missing from the record:

```
/employment-legal:investigation-query [matter name]
What do we still need?
```

**Step 3: Read the answer alongside its citations.** The skill instructs Claude in these words: "Always cite log entry IDs in the answer." A log entry ID identifies an entry in the investigation log, so the citations point the attorney to the entries behind the answer. The plugin's README describes every output as a draft that a lawyer reviews and verifies before deciding, and the cited IDs show which entries to check.